There is no need to return every month and request a new allowance for Claude Agent SDK usage on a Claude plan. A single claim, made in the user's Claude account, is enough, and renewal happens automatically at each later billing cycle. That first claim is the one-time opt-in for the Agent SDK monthly credit, offered from June 15, 2026 to eligible Pro, Max, Team, and Enterprise users.